# Design note: where should an agent's arithmetic happen?

An agent on the Claude API that analyzes large tool results can process them in two places. With regular tool calling, results return to the model, which works through them in its reply. With Programmatic Tool Calling (PTC), Claude writes code that invokes the tools and handles their output in the Code Execution environment.

## What the regular design looked like

The Python baseline in the Claude Cookbook's PTC guide (November 24, 2025) took the first route with `claude-sonnet-4-6` and a mock team expense API. Two consecutive responses show the pattern. The earlier one ended with the stop reason `tool_use` and carried tool use blocks, which are Claude's requests for tools to be called, in this case `get_custom_budget`. The next one ended with `end_turn` and contained exactly one content block, of type text, which was the final answer.

All of the visible analysis sat inside that text block. For each engineer, `claude-sonnet-4-6` pulled out the travel expenses that had been approved, totaled them item by item and compared the result with the budget. Bob Martinez (ENG002), for example, came out as $180.16 + $10.07 + $20.76 = $210.99, under budget.

## What it required

To do those sums in text, the model needed the raw expense records in its context window. The final response therefore used 53,525 tokens, of which 52,533 were input and 992 were output.

## Decision

When a tool returns large, noisy records and the task is to filter, sum and compare them, PTC is the design meant for the job, because it shifts that work out of the model's reply and into executed code. It also helps when the tool is a third-party API that cannot be modified directly. Tools become callable from code execution through the `allowed_callers` field.